Three engineers on a data-notebook product disagree about their SQL agent. One wants every warehouse export sent to the background, another only the queries that drag, and the third thinks Claude should decide.

All three policies work with async tools on the Claude API, given a model that supports them. A custom tool call becomes async when the application's first answer is a running result, a `tool_result` with `"status": "running"`. No tool definition fixes this, so the application chooses per call:

* The export tool, known to be slow, can get a running result on every call.
* The query tool can get one only if it hasn't finished after a few seconds.
* A tool can expose an input that the team defines itself, such as `run_in_background`, so that Claude picks.

That input name is the developers' own, and their code has to read it and answer accordingly.